Rania runs a market-research tool whose sessions use Claude's Managed Agents API on Amazon Bedrock. She has been keeping her own spreadsheet of which lines of work belong to which session, and it keeps drifting out of date. She wants the service itself to tell her what a given session contains.

The beta Managed Agents API on Amazon Bedrock has an endpoint for this, List Session Threads. It returns the threads that belong to one session:

```
GET /anthropic/v1/sessions/{session_id}/threads
```

Rania puts the session's ID in place of `{session_id}` and sends a GET request to the Bedrock host, `https://bedrock.$AWS_REGION.amazonaws.com`. The response's `data` array holds that session's threads, so her tool can read the list on demand. The call covers a single session, so she makes one request for each session she wants to inspect.